A desktop app for a video studio starts three slow jobs on a Model Context Protocol (MCP) server and shows a progress bar for each. Its developer, Lucía, sees updates arriving and needs to know which bar each one should move.

SEP-2575, the Final MCP proposal created 2025-06-18, matches messages to requests by JSON-RPC request ID. Notifications from a `subscriptions/listen` subscription, a long-lived notification channel, are tagged in `_meta` with the ID of the listen request. The same correlation pattern applies to other server-to-client notifications that belong to a specific request. `notifications/progress` is one of these, and it uses the ID of the originating request.

Lucía therefore records each job's request ID beside its progress bar and updates the bar whose ID matches. Because SEP-2575 is preserved as a historical record, she confirms the requirements in the current MCP specification.